A project is the recommended home for a message sweep that runs every day in Claude Cowork. The sweep groups unread Slack, Teams and Gmail messages by topic and drafts replies, and it draws on two things the user supplies: a list of channels and preferences for replies. Creating a project keeps both of these attached.